**Replay steps after `thread_not_found`**

Replay is the recovery path for a message thread (beta) on the Claude Messages API once a continue request returns `thread_not_found`. Send the full conversation from your own copy in a new create request, with `system` and `tools` included:

```json
"thread": {"type": "create"}
```

Later turns continue from the `id` of that new response. If the continue request right after a replay returns `thread_not_found` again, the API may be unable to store that conversation, a very large one for example. Send it without `thread`.